**Using Claude on AWS, Microsoft Foundry and Google Cloud**

Working with Claude on cloud platforms was the subject of two workshops and one breakout session, all scheduled in Japanese. Kazuya Iwami of AWS was listed for the workshop "AI with Claude on AWS: From code to orchestration". Madoka Chiyoda and Nobu Tanahashi of Microsoft were named for the other workshop, "Build AI agents using Claude in Microsoft Foundry". The breakout talk, "Building with Claude on Google Cloud", was assigned to Ivan Nardini and Kaz Sato of Google Cloud. These three cloud partner sessions appeared on the agenda for Anthropic's Code with Claude event in Tokyo.